**`claude plugin validate`**

`claude plugin validate` is a terminal command that also checks custom Claude skills when they are inside a plugin folder. Point it at the plugin:

```bash
claude plugin validate ./my-plugin
```

The command parses the frontmatter of each skill in the plugin, meaning the YAML metadata at the start of each `SKILL.md` file. Any `SKILL.md` whose frontmatter doesn't parse is reported. If the plugin passes, the command prints `✔ Validation passed`.